A freelance web developer had agreed to build a booking app for a small clinic chain, and the client wanted it on Zoho's cloud platform with no servers to maintain. She did most of her coding in Claude Code and wondered whether an official add-on existed for that platform, or whether she would have to rely on something unofficial.

One does exist. The platform is Catalyst by Zoho, a full-stack serverless cloud platform, and its official Claude Code plugin carries the same name, Catalyst by Zoho. The plugin appears in the Claude plugin marketplace at https://claude.com/marketplace/plugins/catalyst-by-zoho, where the listing describes it as the "Official Claude Code plugin for Catalyst by Zoho." That page offers an install option and a link to view the plugin's source, so she can look over the code before adding it.